**Q: Why did Anthropic write "A complete guide to building skills for Claude"?**

Anthropic said it was filling a gap. In its January 29, 2026 announcement, it described a common thread among the developers, power users, teams and MCP connector builders interested in skills: they wanted more detailed guidance on building effective ones. Skills are the means of teaching Claude a workflow once so that it is applied consistently. The guidance people were looking for, by Anthropic's account, ran "from planning and structure to testing and distribution," and it applied to standalone workflows as well as MCP-enhanced integrations. Anthropic put the guide together in response.